**Q: `anthropic_models` data source in Terraform: which thinking types does it list, and what's the shape?**

There are four. In the Anthropic Terraform provider, `items.capabilities.thinking.types` has one nested attribute for each thinking type: `adaptive`, `between_tools`, `disabled` and `enabled`. Each of the four is an object containing a read-only Boolean named `supported`, so the value you test sits one level below the type name. The full paths are:

- `items.capabilities.thinking.types.adaptive.supported`
- `items.capabilities.thinking.types.between_tools.supported`
- `items.capabilities.thinking.types.disabled.supported`
- `items.capabilities.thinking.types.enabled.supported`

A flag tells you whether that model accepts thinking of the matching type. Because the attributes are read-only, Terraform reports them for each model in `items`, and you do not set them in your configuration.